A product demo exported as an animated file reaches Claude as one frame: the first. Everything that happens later in the animation goes unused, because Claude vision does not support animations. The same rule holds whichever accepted format carries the file. The accepted list has four entries, WebP (`image/webp`), GIF (`image/gif`), PNG (`image/png`) and JPEG (`image/jpeg`), and a developer preparing uploads for the Claude API should produce files in one of them.